Thu Trang Wood moved her team's ticketing tool server from a locally launched process to a web endpoint. Her existing smoke test still tries to spawn the server as a subprocess, and she needs it to test the HTTP version.

For an HTTP server built on the MCP TypeScript SDK v2, the guide in Anthropic's mcp-builder skill swaps the transport. The test no longer launches the server. She starts it herself first:

```bash
TRANSPORT=http npm start
```

Then the script connects with `StreamableHTTPClientTransport`, the client transport for Streamable HTTP, in place of `StdioClientTransport`. It comes from `@modelcontextprotocol/client`, the same package as `Client`:

```typescript
import { Client, StreamableHTTPClientTransport } from "@modelcontextprotocol/client";

const client = new Client({ name: "smoke-test", version: "1.0.0" });
await client.connect(new StreamableHTTPClientTransport(new URL("http://127.0.0.1:3000/mcp")));
```

Her `listTools` and `callTool` checks follow the connection as before.